"Can you show me the math on one real-looking request?" asks Daniel, a product manager who has to explain API spending to his director. A worked illustration helps: a Claude Sonnet 5 call through the Messages API whose response reports these billed token counts in its `usage` block.

```json
"usage": {
  "input_tokens": 780,
  "output_tokens": 41
}
```

As listed in August 2026, Claude Sonnet 5 cost $2 per million input tokens and $10 per million output tokens. Each count is multiplied by its own rate, and the two results are added:

```
780 input tokens × $2 per million  = $0.0016
41 output tokens × $10 per million = $0.0004
total                              = $0.0020
```

The illustrative call came to about $0.0020. Daniel can repeat the calculation for his own product by using the counts from his team's responses and today's rates from Claude's pricing page.